Priya coaches a youth swim team and has two accounts on the same registration website, one for herself and one she uses for the club. Both are saved in her password manager. If an assistant signs in on her behalf, she wants to decide which account it uses, and she wants the option to refuse.

The 1Password connector for Claude Duet puts that decision with her. The user approves each login request, and the approval happens in 1Password. When Claude Duet asks for a login, Priya sees which site it wants to sign in to. She can then choose the login that Claude Duet may use, or deny the request.

Because approval applies to each request, she picks the club account for a club task and can turn down a request for a site she didn't expect.